**Hearing a proposed file edit before approving it in Claude Code**

To listen to exactly what a file edit will change before answering its approval prompt, you need the diff as readable text. Claude Code provides it line by line, where `-` marks a removed line and `+` marks an added one. Tables get similar treatment: the box-character grid in Claude's replies gives way to sentences of the form `Header: value`. Both formats belong to screen reader mode, which is opt-in and can be started for a single session with `claude --ax-screen-reader`.